**Decision guide: extending a Claude Platform agent**

On the Claude Platform, tools and permissions decide what Claude can do, and tool use is what gives Claude reach. An agent can also be extended beyond the developer's own code through built-in tools, Skills and MCP servers. The table matches common needs to the feature that fits.

| The need | The feature | The reason |
|---|---|---|
| Searching the web, fetching web content or running code | Anthropic's built-in tools | Web search, web fetch and code execution run on Anthropic's infrastructure. |
| Following the same procedure on many API calls | Skills | A Skill packages a procedure once so that it can be reused across calls. |
| Connecting Claude to a third-party tool | An MCP server | MCP servers make the connection without the developer writing a tool schema. |
| Reasoning through a hard problem | Extended thinking | It lets Claude reason through the problem. |

**Questions to ask before choosing**

*Is the capability already built in?* Check for web search, code execution or web fetch before writing your own equivalent, because Anthropic's infrastructure runs these for you.

*Is the missing piece a method or a connection?* A repeatable way of doing a job points to a Skill. Access to someone else's tool points to an MCP server.

*Is the gap about acting or about thinking?* Reach comes from tool use, while working through a difficult problem calls for extended thinking.

*Is the gap about what Claude can see?* That limit is set by the context window, which bounds the information visible to Claude, and it is a separate matter from tools and permissions.